A disabled key version is one cause of a broken Google Cloud Storage bucket in Enterprise Frontier Safeguards (EFS, in beta) customer-owned storage, and this command fixes it:

```bash
gcloud kms keys versions enable
```

When the key version is scheduled for destruction, run `restore` before you enable it. Changed grants or settings and a deleted custom role have their own fixes. Any failure outside these three causes goes to your Anthropic account team.